**`--callback-url` and `MCP_OAUTH_CALLBACK_URL` (MCP Inspector TUI)**

`--callback-url`, or the environment variable `MCP_OAUTH_CALLBACK_URL`, overrides the OAuth callback address of the MCP Inspector TUI, the Inspector's terminal interface. The override matters because only one TUI OAuth flow can hold the default port `6276` at a time, and a second concurrent flow fails with `EADDRINUSE`. Give each instance a different fixed port, or use port `0` for an OS-assigned ephemeral port when your authorization server registers redirect URIs dynamically:

```bash
mcp-inspector --tui --catalog mcp.json --callback-url http://127.0.0.1:0/oauth/callback
```